`--repository-folder` is a self-hosted runner option in Claude Code that names the folder sessions use for a repository at `--capacity 1`. Version 2.1.329 changed it to take most folders in the base folder at that capacity. Above capacity 1, a folder there stops start-up. A session for another repository that overlaps such a folder is refused.